A release checklist for a veterinary clinic's appointment assistant on Claude Sonnet 5.5 has one line for the history rewrite: "no more lost reasoning." The assistant's system prompt used to be re-rendered each turn, and under preserved thinking the Claude API requires the `system` prompt, `tools` and earlier messages behind a thinking block to match on replay.

The checklist needs two lines. Arm 3 of the three-arm protocol runs the fixed harness on the frozen eval inputs with `drop_block` set in the eval runner's configuration, so invalid thinking is dropped instead of failing the request. It succeeds when:

1. The test slice shows no `prefix_binding_mismatch` entries. Model-check entries, tied to switching models mid-conversation, are counted separately.
2. The eval score is within noise of Arm 1, the original harness's existing score.

A zero counts only if the slice actually replays thinking blocks on most turns.